The `unavailable` type of `cache_miss_reason` means Claude API cache diagnostics had no diagnostic information for a request that was nonetheless processed normally. One case is that `model`, `system` and `tools` match while another prompt-affecting parameter differs: `tool_choice`, `thinking`, `context_management`, `output_config`, `output_format`, or the set of active `anthropic-beta` headers. Another is a very long conversation whose divergence lies beyond the comparison horizon. Those parameters should stay constant for the lifetime of a cached conversation. If the result persists, the manual troubleshooting checks for prompt caching apply.